Two to three senior users, willing to champion the project, are the partners that Anthropic recommends a financial institution recruit when it pilots an AI agent. In Anthropic's view, the feedback these users give and the credibility they carry count for more than getting the technology perfect. The advice appears under the label "Build your coalition" in the first roadmap phase of Anthropic's financial services guide to building autonomous AI agents.